Markifact's TikTok Ads MCP, which the TikTok Ads by Markifact plugin in the Claude marketplace uses, pulls TikTok Ads reports. Markifact's listing names one kind specifically, saying that the MCP "pulls reports including GMV Max." Reporting is one of the plugin's three stated jobs in Claude, alongside creating and managing TikTok Ads.